A plugin author filled in her name and project website in her Claude Code plugin's `plugin.json` file, but neither value seems to be picked up. She suspects that she wrote one of the fields in the wrong form and wants a way to confirm it.

Claude Code 2.1.326 (November 16, 2026) added a note that appears when a malformed `plugin.json` field, such as `author` or `homepage`, is ignored. It shows in two places: in `/plugin` inside a session, and in the output of this command:

```bash
claude plugin list
```

She runs the command or opens `/plugin` and looks for the note. Seeing it confirms that a field was ignored for being malformed, and she can correct `plugin.json` and check again. `author` and `homepage` are examples of such fields, not the complete list.